**People keep saying "agent loop" about computer use. Meaning?**

It names the cycle at the core of Claude's computer use tool: Claude requests tool actions, your application runs them, and your application returns the results to Claude. On the Messages API with `computer_toolset_20260801`, a request for action is a response whose `stop_reason` is `tool_use`, containing blocks such as `left_click` or `screenshot`. You perform them in order in your own environment and send back a `user` message with one `tool_result` for each `tool_use` block. That exchange repeats without user input. Once no more actions are needed, Claude returns a text response instead, so a single API call is usually only one pass through the cycle.